Display dimensions in a `tools` entry reveal which generation of Claude API desktop control a codebase uses. An entry that sets `display_width_px` and `display_height_px` next to `name: "computer"` goes with a loop that reads each requested action from `input.action`:

```json
{"type": "computer_20251124", "name": "computer", "display_width_px": 1280, "display_height_px": 800}
```

The numbers are example values. Such code still runs where the model and platform offer this form. It is the earlier computer use tool, `computer_20251124`, under the beta `computer-use-2025-11-24`.